**Q: Does Anthropic's clinical-trial-protocol skill come with a protocol template, and where do the statistics go in it?**

Yes. The clinical-trial-protocol skill in Anthropic's GitHub repository anthropics/healthcare includes an asset named `FDA-Clinical-Protocol-Template.md`. It is a suggested format for Phase 2 and 3 trials funded by the National Institutes of Health (NIH) and conducted under an FDA Investigational New Drug (IND) or Investigational Device Exemption (IDE) application. Statistics belong in Section 9, Statistical Considerations. That part includes 9.2 Sample Size Determination, 9.3 Populations for Analyses and 9.4 Statistical Analyses. Section 9.4 is divided further into subsections such as 9.4.1 General Approach and 9.4.2 Analysis of the Primary Efficacy Endpoint(s).